Projects, issues, sprints and comments are the resources that the agent-built app in riv2025-long-horizon-coding-agent-demo (an archived Anthropic repository) is expected to serve over REST. `BUILD_PLAN.md` lists routes such as `POST /projects` for projects, `POST /projects/{id}/issues` for issues, `PATCH /sprints/{id}` for sprints and `POST /issues/{id}/comments` for comments. API Gateway and Lambda sit behind them, and Zod schemas in the generated `shared/` package define every request and response type. The app that results is named Canopy.